**Microsoft 365 connector write tools: the December 9 default change**

The Microsoft 365 connector's write tools in Claude are the subject of an Anthropic changelog announcement titled "Microsoft 365 connector write tools turning on by default." According to that notice, starting December 9, write tools that are off by default and have not been blocked by any admin will gradually turn on, and they will come on with the "Always ask" setting. The change covers eligible Team and Enterprise organizations whose first addition of the Microsoft 365 connector happened before November 9.